A theme park's ride-status assistant depends on an MCP tunnel in Claude Enterprise, and its setup token turned up in a public code snippet. Nothing else was exposed. The engineer's instinct is to rotate everything on every host that evening.

The leaked-token procedure is narrower. It covers one kind of exposed token and has three steps in a fixed order:

1. Revoke the token, which the Owner does.
2. Check the tunnel's certificates and tokens.
3. Deploy new connect tokens.

Step three applies only when the token that leaked was a connect token. With a setup token, the park works through the first two steps, though the check can lead on to further action if it finds an unknown certificate or a revoked certificate authority. Had both kinds of token been exposed, the team would check when to respond to a compromise.